Claude Mythos Preview supports extended thinking, the setting that gives Claude a thinking token budget via `budget_tokens`, with available status on the Claude API's Messages API. That is the only platform listed for this model and feature. Amazon Bedrock, Claude Platform on AWS, Claude Models on Google Cloud and Microsoft Foundry do not include Claude Mythos Preview among their extended thinking models.